At a medical-device distributor, Kofi must test two things: a cash review done each business day and an approval applied to every vendor payment, of which there were several thousand. He suspects they need different sample counts.

They do, under the sample size guidance of the audit-support skill in Anthropic's finance plugin (knowledge-work-plugins repository), which supports SOX 404 control testing. A daily control, with an expected population of about 250, takes 20 items at low risk, 30 at moderate risk and 40 at high risk. A per-transaction control with a population under 250 takes the same 20, 30 or 40. Once a per-transaction population reaches 250 or more, the figures become 25, 40 and 60.

If Kofi rates both controls high risk, he tests 40 instances of the daily review and 60 vendor payments.